**Using a second model inside a Managed Agents workflow run**

Suppose a Claude Managed Agents session runs an agent on `claude-opus-5-6`, and you want part of its dynamic workflow (a background program running many agents) to use `claude-haiku-5-5`. Agents that the workflow defines itself, known as inline agents, take the model of the session's agent, here `claude-opus-5-6`. The way to bring in the other model is to create those agents beforehand and list them in `workflows.predefined_agents`. A run can mix listed and inline agents, and if you list nothing, every agent in it is inline. Managed Agents is in beta, and dynamic workflows rely on the `multiagent_20261001` type, which Amazon Bedrock lacks.